The quality checklist of the initiating-coverage skill, in the anthropics/financial-services repository from Anthropic, has an "Analysis Depth" group with five items. An initiation report needs a comprehensive business model analysis and a detailed competitive assessment. It analyzes 3-5 years of financial trends, identifies and quantifies 8-12 risks, and covers the management team at 300-400 words per executive.